The Working Session is the regular meeting of the MCP Core Primitives Working Group, a Model Context Protocol community group. It takes place weekly, lasts 60 minutes, and is used for technical discussion and proposal review. Proposals are developed in the GitHub repository `modelcontextprotocol/core-primitives-wg`, and the group's Discord channel is `#core-primitives-wg`. Meetings are listed on the community calendar at https://meet.modelcontextprotocol.io/tag/core-primitives-wg.